**Review comments on a pull request: "Add Claude login to the desktop client"**

The change adds signing in with Claude, a beta Claude Platform feature, to a note-taking product with a website and a desktop app. The reviewer requested four fixes.

**Blocking: how the desktop app learns the result.** The description says that the desktop app opens the sign-in and then polls our back end until a result appears. Remove this. A desktop, mobile or CLI app that waits for a sign-in's result must not obtain it from the back end, by polling or similar means, because someone else could sign in as our user. The website flow is fine: each click on the Claude sign-in button sends the user to Claude, exchanges the returned code for an ID token, and finds or creates the account.

**Blocking: accounts with a single login.** New accounts get Claude as their only way in. Some people in Claude Enterprise organizations can't sign in with Claude, including people who originally signed up that way. Every account needs a second login method.

**Missing request: email address.** The welcome screen displays an email address that the sign-in never asks for. The signed ID token includes an account identifier, and it adds the email address and name only when the app requests them and the user approves. Claude credentials never reach us.

**Missing request: offline access.** The description promises a later check that the user's access hasn't ended. That check needs new ID tokens, and getting them requires asking for offline access. A sign-in with offline access creates a sign-in connection, which either we or the user can end, so the check has to handle a connection that no longer exists.